The `stakeholder-summary` skill, part of the commercial-legal plugin in Anthropic's claude-for-legal repository, does not fix a delivery channel for its contract summaries. The summary goes to the stakeholder through whatever channel is specified in the plugin's configuration file, `~/.claude/plugins/config/claude-for-legal/commercial-legal/CLAUDE.md`. If that channel is Slack, the summary is kept under 150 words. If it is email, the skill's standard format is fine as-is.